# Choosing a layout: folders by kind or a folder per agent

`ant apply`, in Anthropic's `ant` CLI (2.18.0 or later), accepts two ways of arranging Claude Managed Agents files. They differ in how a directory walk recognizes each file.

**Folders by kind.** A file placed directly in `agents/`, `environments/`, `memory_stores/`, `vaults/` or `deployments/` is picked up because of its location, so `vaults/team.yaml` or `environments/cloud.yaml` can be named freely.

**A folder per agent.** Here `agents/<agent-name>/` holds `agent.md`, `environment.yaml`, `vault.yaml` and `deployment-<name>.yaml`. These files sit one level below `agents/`, so recognition depends on the other rules: a top-level `type:`, or a filename that is or starts with `agent`, `environment`, `memory_store` or `deployment`. Files named only for their kind take the directory's name.

| File | Picked up? | Reason |
|---|---|---|
| `agents/billing/agent.md` | Yes | Name is a kind |
| `agents/billing/environment_staging.yaml` | Yes | Kind leads the name |
| `agents/billing/staging-environment.yaml`, no `type:` | No | Kind doesn't lead |
| `agents/billing/vault.yaml`, no `type:` | No | Filenames never make a vault |
| `agents/billing/vault.yaml` with `type: vault` | Yes | Declared type |
| `vaults/team.yaml` | Yes | Directly in `vaults/` |

In both layouts, a directory containing `SKILL.md` is treated as a skill.

The layout does not fence off a run. Suppose you pass only `agents/billing/deployment-nightly.yaml`. The plan also takes in whatever that file references, such as its agent and environment, applying them in dependency order and filling in their IDs. It further covers every resource already tracked in `claude-lock.json`, the ID record that `ant apply` maintains, including those in other agents' folders. Run with `--dry-run` to see the full list before applying.